# Federation Rules in the Anthropic Terraform Provider

A federation rule is an authorization rule that binds an external OIDC (OpenID Connect) identity to Anthropic. The Anthropic Terraform provider, which is in public beta and installs from the source address `anthropics/anthropic`, reads such a rule through its `anthropic_federation_rule` data source.

A rule can be read as four parts: whose tokens it accepts, what those tokens must contain, what it targets, and what it grants.

The issuer comes first. `issuer_id` is the tagged ID of the issuer whose tokens the rule accepts, and `issuer_name` is that issuer's display name at read time. The rule has its own labels as well: `name`, a slug identifier chosen by an admin, and `description`, which is optional free text.

Next is `match`, the set of conditions that the verified JWT (JSON Web Token) must satisfy for the rule to apply. Its fields are `audience`, `claims`, `condition` and `subject_prefix`, and every field that is populated has to pass.

The third part, `target`, says what the rule targets. The provider's documentation says to check its `type` before reading the other fields. When `type` is `service_account`, tokens minted through the rule act as that service account. The nested `target.service_account` identifies the account by `service_account_id`, its tagged ID, and by `service_account_name`, a display name at read time that is ignored on writes.

Last is the grant. The rule evaluates its match conditions and mints an OAuth access token for the resolved target, carrying the space-separated scopes listed in `oauth_scope`. That token is scoped to a single workspace where the rule is enabled. If the rule is enabled for more than one workspace, the caller picks the workspace at exchange time.